Moving a changelog-writing agent from on-demand runs to a weekly job raised a worry at a developer-tools company. The on-demand runs mount a GitHub repository, use stored credentials and carry a spending cap, and nobody wanted to lose those.

Claude Managed Agents (beta, header `anthropic-beta: managed-agents-2026-04-01`) keeps them. A CreateDeployment request, which sets up sessions that fire on a schedule, supports optional session config such as `resources`, `vault_ids` and `budget` the same way CreateSession does. The company can add the same blocks to the deployment body:

```json
"resources": [
  {
    "type": "github_repository",
    "url": "https://github.com/owner/repo",
    "authorization_token": "ghp_..."
  }
],
"vault_ids": ["vlt_abc123"],
"budget": {
  "type": "limit",
  "max_list_cost": { "amount": "1500", "currency": "USD" }
}
```

The `vault_ids` point to vault credentials (MCP auth and environment variables). The budget amount is in cents, so `"1500"` is $15.00, and it is copied onto each fired session.